**I assume code contributed under the claude-code-playground CLA carries no warranty from the contributor. Correct?**

Correct by default, with two exceptions. Section 6 of the Individual Contributor License Agreement (CLA) v2.2 for Anthropic's claude-code-playground repository has contributors provide their Contributions, meaning the original work they intentionally submit to Anthropic, PBC, on an "AS IS" basis. That basis excludes warranties or conditions of any kind, whether express or implied. Four are named: title, non-infringement, merchantability, and fitness for a particular purpose. The list is introduced with "including, without limitation," so the disclaimer is not confined to those four.

The exceptions come from the clause's opening words, "Unless required by applicable law or agreed to in writing." Where applicable law requires otherwise, or where something different has been agreed in writing, the default disclaimer gives way.